# Migration note: reusing a scheduled deployment's opening events for a one-off session

A team runs a weekly dependency review through a scheduled deployment in Claude Managed Agents and wants to launch the same review on demand. Both a scheduled deployment and a session create call take a field named `initial_events`, a list of events supplied up front, so copying the list across looks safe. The two fields do not accept the same event types.

**What has to be removed.** The deployment's list opens with a `system.message`. That type is valid for a scheduled deployment, but session creation refuses it. A session can be seeded with `user.message` and `user.define_outcome` only, and the list holds 50 events at most.

**Why the leftover event cannot be ignored.** The platform does not skip a bad entry and keep the rest. Every event is checked against the content rules that the send-events endpoint applies, and a single failure rejects the request as a whole. With the `system.message` left in, no session is created.

**Other types to filter out.** If the list was assembled from an older conversation, drop `user.tool_confirmation`, `user.tool_result` and `user.custom_tool_result`, because a new session has no agent turn yet. Drop `user.interrupt` as well, because there is no turn for it to stop.

The cleaned-up launch in the Python SDK names the agent, the environment (the template for the container where tools execute) and the task:

```python
session = client.beta.sessions.create(
    agent=AGENT_ID,
    environment_id=ENVIRONMENT_ID,
    initial_events=[
        {"type": "user.message", "content": [{"type": "text", "text": "Review our dependencies and list outdated ones."}]},
    ],
)
```

This one call both creates the session and delivers the task, so no separate send follows it.